**Picking up a paused inquiry without guessing**

When a customer's answers arrive in a later session, Anthropic's claude-for-manufacturing plugin needs to pair each answer with its question and avoid redoing the inquiry. Pairing works because the questions in `open_questions` are preserved verbatim on the saved intake form, with the numbering they had when sent. Restarting is avoided through the Open work page: the new session loads it, finds the line carrying the RFQ reference, and opens the page's copy of the form. Work then carries on from the step held in `paused_at_step`.